A two-person startup's founder, Aisha, lists the service accounts in her organization's default Claude workspace and finds the list shorter than she expected. She starts to wonder whether a teammate removed something.

The explanation may lie in what the Claude API's List Service Account Workspace Members endpoint covers. `GET /v1/organizations/workspaces/{workspace_id}/service_accounts` does not include the implicit default-workspace membership in its list. A service account whose tie to the default workspace is that implicit membership will not appear, so Aisha should not read its absence as proof that it was removed or lacks membership there.

One other omission can shorten the result: memberships of archived service accounts are left out too. Aisha should also check `next_page`, since a page holds 20 results by default. The call requires an OAuth access token with the `org:admin` scope; Admin API keys are not accepted.